**Writing an automatic top-up routine for paused sessions**

Code that raises the cap whenever a Claude Managed Agents (beta) session pauses at its budget has two gaps to cover. First, the request that crossed the limit finished, so spend usually exceeds the former `max_list_cost` by a fraction. Second, reported cost is rounded to the nearest cent, whereas the update is validated against the exact amount, which may be a little higher. Both gaps close if the routine reads the session's `usage.list_cost` and adds at least one cent to get the new cap.